A sales-forecasting app has Claude run code that writes intermediate data files during a long analysis. When the analysis is interrupted and the app resumes it, those files are gone.

The cause is a value the app failed to carry forward. On the Claude API, a long-running turn with server tools, which Anthropic runs, might stop with `stop_reason: "pause_turn"`. With the code execution tool, the response includes a `container`, which is where the turn's files live. A continuation request that omits the container's ID runs in a new container, and files from earlier in the turn are lost.

Whenever a paused response includes a `container`, the forecasting app should read its ID and send that ID back in the continuation request. The request also needs the paused response passed back as-is and the same tools as before.